**My cold emails keep bouncing, and I'm worried a cleanup would throw out good addresses too. Is there a plugin in the Claude marketplace that checks a contact list before I send?**

AgentsVerify is a plugin listed in the Claude marketplace on claude.com for this job. According to its listing, it verifies email lists before outreach, with two aims: reducing bounces and keeping more valid contacts. The listing says this includes addresses on catch-all domains, meaning domains that accept mail for any address. Its description reads: "Verify email lists before outreach to reduce bounces and keep more valid contacts, including on catch-all domains." Those benefits are the listing's own claims about AgentsVerify. The plugin's marketplace page has an "Add to Claude" link.